**Java dev here. I want a progress bar showing spend versus cap for an agent session. Which fields feed it, and can it go over 100%?**

Both numbers are on the Claude Managed Agents (beta) session object. The `budget` holds the cap, `maxListCost` in Java, and `usage.listCost` is the list cost consumed so far at public list rates. The API name is `usage.list_cost`; PHP matches Java, while C# and Go use `Usage.ListCost`. Amounts are in US cents.

Let the bar exceed 100%. When a session pauses with the stop reason `budget_reached`, its consumed cost reads at or a fraction past the cap, because the model request that crossed the cap completed before the pause. A session capped at `"50"` (50 cents) can pause showing `"53"`, which is expected and not a billing error.